**Content-type error when streaming from Amazon Bedrock**

*Claude Code fails my Bedrock requests with an error naming some content-type. Can I just disable the check?*

You can, but fix the gateway instead. Claude Code checks that an Amazon Bedrock streaming response carries the content-type `application/vnd.amazon.eventstream`. When the response carries a different one, the request fails with an error naming that type. The error tells you that a gateway or proxy is transforming the response.

The recommended fix is to configure the gateway to forward both the `Content-Type` header and the body unmodified. The bypass is the environment variable `CLAUDE_CODE_DISABLE_BEDROCK_CONTENT_TYPE_GUARD`: setting it to `1` skips the check, and it requires Claude Code v2.1.208 or later.